**Q: Two small things. Can our Claude Code telemetry show which model the lines-of-code numbers belong to? And is there a quicker way to find a plugin than scrolling through a whole marketplace?**

Both arrived in the same release, Claude Code 2.1.172 on June 10, 2026.

For telemetry, the OTEL (OpenTelemetry) metric `claude_code.lines_of_code.count` gained a `model` attribute, so your line counts can be separated by model.

For plugins, the `/plugin` command gained a search bar that appears when you browse a marketplace's plugins. Open the marketplace in `/plugin` and search there instead of scrolling the list. If either feature is missing on a machine, `claude --version` tells you whether it is running an older build.